# Code Review: A Profile Lookup Script for AWS and Google Cloud

The script under review calls Get User Profile, a beta Claude API endpoint that returns the record of an entity a platform serves. It has one function per cloud.

```bash
get_profile_aws() {
  curl https://aws-external-anthropic.$AWS_REGION.api.aws/v1/user_profiles/$USER_PROFILE_ID \
      -H 'anthropic-version: 2026-10-21' \
      --aws-sigv4 "aws:amz:$AWS_REGION:aws-external-anthropic" \
      --user "$AWS_ACCESS_KEY_ID:$AWS_SECRET_ACCESS_KEY" \
      -H "x-amz-security-token: $AWS_SESSION_TOKEN" \
      -H "anthropic-workspace-id: $ANTHROPIC_AWS_WORKSPACE_ID"
}

get_profile_google() {
  curl https://claude.googleapis.com/v1/projects/$ANTHROPIC_GOOGLE_CLOUD_PROJECT/locations/global/claudeOrganization/invoke/v1/user_profiles/$USER_PROFILE_ID \
      -H 'anthropic-version: 2026-10-21' \
      -H "Authorization: Bearer $(gcloud auth application-default print-access-token)"
}
```

**AWS function: approved.** It targets Claude Platform on AWS. Notice that `$AWS_REGION` is used twice, once in the hostname and once in the `--aws-sigv4` string. The access key and secret go in `--user`, separated by a colon, and the session token goes in `x-amz-security-token`.

**Google function: approved.** It targets Google Cloud (Anthropic managed). The project name and `locations/global/claudeOrganization/invoke` come before the usual `/v1/user_profiles/` path, and `gcloud auth application-default print-access-token` supplies the bearer token.

**Question on headers.** A teammate asked why only the AWS function sends `anthropic-workspace-id`. The endpoint lists it as an optional string header, alongside the optional `anthropic-version` string and the optional `anthropic-beta` array of AnthropicBeta values. The AWS form of the call includes it, and the Google Cloud form leaves it out.

**Requested change.** Add a comment stating what `USER_PROFILE_ID` must contain. It fills `user_profile_id`, the endpoint's only path parameter, which is a string beginning with `uprof_`.